An institutional salesperson opens a research note minutes before calling a client. The client's first question will be whether the company did better or worse than the market expected, by how much, and why. She does not want to dig to page six for the answer.

The earnings-analysis skill, in the earnings-reviewer agent plugin of Anthropic's GitHub repository anthropics/financial-services, puts that answer first. Its beat/miss analysis, the comparison of reported results against estimates, has three requirements. Claude is told to lead the earnings update with whether the company beat or missed estimates. It must quantify the variances, and the skill's illustrative wording is "Revenue beat by $120M or 3%", which gives both a dollar amount and a percentage. Finally, it must explain why results differed from expectations, so the salesperson has a cause to offer along with the number.